Three bug reports reach a company that sells Claude API access to chatbot builders through its gateway. Some traffic belongs to nobody, some calls fail outright, and one bot seemed to forget its reasoning halfway through a chat.

All three can trace back to the user profile ID, the `uprof_` value in the `anthropic-user-profile-id` header that ties a request to one end customer.

- With no ID, the request isn't attributed to any end customer.
- With a malformed or unrecognized ID, the Claude API rejects the request with a `400`.
- With a switch to or from a `passthrough` ID mid-conversation, the conversation can lose its earlier thinking blocks, and Claude then answers without that reasoning.

`passthrough` is the `access_type` for companies that buy API access. The gateway should send the same `passthrough` ID on every request in a conversation, including when it counts tokens.